**One agent, two deployments: a lesson in mapping model IDs for self-hosted Claude Managed Agents**

Suppose an agent definition names `claude-opus-5-6`, its Claude API ID, and runs on two self-hosted Claude Managed Agents servers. The first server calls Microsoft Foundry directly. The second calls a model gateway that accepts Amazon Bedrock's InvokeModel format. The agent stays the same in both places, and each server translates the ID with a different setting.

**Cloud provider: `model_id_overrides`.** The Foundry server sends the model ID as the deployment name, but this account's deployment is called `team-a-opus`. An override bridges the difference:

```yaml
inference:
  provider: foundry
  foundry:
    resource: my-resource
  model_id_overrides:
    claude-opus-5-6: team-a-opus
```

An override is needed when the cloud account holds the model under an ID other than the one the server sends. It is a rename and not a substitution. The two IDs must refer to the same model, because the server shapes each request for the model that the agent names.

**Gateway: `model_map`.** The second server lists the ID that its gateway expects (the `credentials` block is omitted here):

```yaml
inference:
  provider: gateway
  gateway:
    url: "https://llm-gateway.example.com/v1/model/{model}/invoke"
    format: bedrock-invoke
    model_map:
      claude-opus-5-6: "us.anthropic.claude-opus-5-6"
```

In `url`, the gateway's model route, `{model}` shows where the ID is placed. For `bedrock-invoke`, the address has to use `https://` and finish with `/invoke`. Values in `model_map` are always quoted.

The map also decides what is allowed. If someone later writes an agent for `claude-sonnet-5`, this server refuses the model until `claude-sonnet-5: "us.anthropic.claude-sonnet-5"` joins the map.